**Turning background plugin refreshes on or off in Claude Code**

Whether a registered marketplace and the plugins from it refresh in the background is something an administrator can set for each marketplace entry in Claude Code. To stop the refreshing, the administrator writes `false`, and to keep it running, `true`. The field that takes this value is `autoUpdate`, inside the marketplace's `extraKnownMarketplaces` entry.

```json
{
  "extraKnownMarketplaces": {
    "your-marketplace": {
      "source": { "source": "github", "repo": "your-org/your-marketplace" },
      "autoUpdate": false
    }
  }
}
```